# Questions and Answers: Load Testing a Claude Agent SDK Host

**How many concurrent Claude Agent SDK sessions fit on one self-hosted machine?**
As many subprocesses as its RAM can hold, because each session runs in a subprocess of its own. Subtract overhead from the host's memory and divide by the most memory one session needs:

```text
agents per host = (host RAM - overhead) / (per-session RAM ceiling)
```

**Where does the ceiling come from?**
From a test run. Drive a representative session to the length you are targeting, with the tool load you expect, and record its peak RSS (resident set size, meaning physical memory in use).

**How can I see what the session was doing during that run?**
Configure OpenTelemetry through environment variables on the container or orchestrator. Calls to `query()` then export spans, metrics, and log events to your collector, which shows the tools that ran, their durations, and the point where a session stalled.

**What do I set if I want only metrics and logs?**

```bash
CLAUDE_CODE_ENABLE_TELEMETRY=1
OTEL_METRICS_EXPORTER=otlp
OTEL_LOGS_EXPORTER=otlp
OTEL_EXPORTER_OTLP_PROTOCOL=http/protobuf
OTEL_EXPORTER_OTLP_ENDPOINT=http://collector.example.com:4318
```

The endpoint shown is a placeholder for your own collector.

**What changes when I add traces?**
Two more lines. The beta variable is required for traces alone:

```bash
CLAUDE_CODE_ENHANCED_TELEMETRY_BETA=1
OTEL_TRACES_EXPORTER=otlp
```

**Why can't I find the prompt or the tool inputs in my collector?**
Exports leave out prompt text and tool inputs unless you enable them with opt-in flags.